A moving company hires two hundred seasonal coordinators each summer, and its developer dreads imaging every loaner laptop with a program that screens requests to Claude. Last year a dozen machines were missed.

For a Claude Enterprise organization, Inference hooks remove that step. The feature sends each governed request to the company's AI security server, an HTTPS service that returns an allow or deny verdict. The hook runs on Anthropic's servers, after the request has left the client and before the model runs, so user devices need nothing installed or deployed.

Because of that placement, every governed request is treated uniformly across all Claude products in the organization, whichever laptop sent it. The beta file checks are narrower: they also run on Anthropic's servers, but they cover only some uploads on claude.ai.